**Organization-level authorization for Claude Tag on Slack Enterprise Grid**

The organization-level authorization is what lets the Claude app (Claude Tag) work under an organization-level install on Slack Enterprise Grid, where one Slack organization contains several workspaces. It can be revoked on Slack's side without anything changing in Claude. Once it is revoked, Claude never receives the mentions at all. Every workspace in the Grid goes silent, and `@Claude` mentions get no reaction and no reply in any channel or direct message.